**Right now I concatenate every text chunk myself and estimate token counts from string length. Surely the Claude TypeScript SDK has something better for streamed responses?**

It does: `stream.finalMessage()`. Open the stream with `client.messages.stream()`, handle events in a `for await` loop for live display, and then await `finalMessage()` to receive the complete message. The token usage comes with it, so `finalMessage.usage.output_tokens` replaces your estimate.

```typescript
const stream = client.messages.stream({
  model: "claude-opus-5-6",
  max_tokens: 64000,
  messages: [{ role: "user", content: "Summarize the rules of chess" }],
});

for await (const event of stream) {
  if (event.type === "content_block_delta" && event.delta.type === "text_delta") {
    process.stdout.write(event.delta.text);
  }
}

const finalMessage = await stream.finalMessage();
console.log(`Tokens used: ${finalMessage.usage.output_tokens}`);
```

There is no need to wrap `.on()` events in `new Promise()`, because `finalMessage()` handles the completion, error and abort states internally.